# Moving knowledge into skills: two cases from the StockPilot workshop

Anthropic's StockPilot workshop, part of Code with Claude 2026, teaches agent decomposition with a three-part framework. A *tool call* is a single stateless, deterministic function. A *skill* is a set of instructions that the agent reads on demand. A *subagent* is a separate agent with a context window and a goal of its own. Power and cost both rise from the first to the third. Two of the workshop's three build cycles enable skills, one in place of prompt text and one in place of a tool.

The first cycle deals with the prompt. Some policy lives both in `LEGACY_PROMPT` and in `notify-templates/SKILL.md`. The suggested fix is to swap to `SHORT_PROMPT` and turn on two skills, `notify-templates` and `weekly-report`. Running the evals with `--task F3`, the batch low-stock alerts, checks the result. Task R9 would show a flip too, but at about 8 minutes it is one the workshop advises skipping.

The third cycle deals with forecasting. Participants run task F2, a promo reorder with a forecast, and ask where the confidence number gets lost. They enable the `forecasting` skill and remove the `forecast_demand` tool. Whether a second agent takes part, and how, is left for the participant to decide. Verification uses `--task F2,R7`.

Claude Code assists with the diagnosis in both cycles. The repository's `.claude/CLAUDE.md` file directs it to "explain-then-edit": it makes the requested change but presents its reasoning first, so that participants learn while they work. One prompt that the workshop recommends is "diff LEGACY_PROMPT against the reorder-policy skill".